**Revoke permission** is the Microsoft Entra command that withdraws a permission the tenant approved for Claude's Microsoft 365 connector. A Microsoft Entra administrator reaches it by opening **Enterprise applications**, selecting **M365 MCP Server for Claude**, and opening **Permissions**. On the **Admin consent** tab, they find the permission under **Microsoft Graph**, open the menu next to it, select the command, and confirm. The revoke applies to the tenant. People listed on the **User consent** tab keep their own grants, which are removed with Microsoft Graph or PowerShell.